Each mod folder in the anthropics/claude-code repository is a complete Claude Code plugin. It contains `.claude-plugin/plugin.json`, a `hooks/hooks.json` that names the hooks module, and TypeScript under `hooks/`. That TypeScript is typed against the plugin API's declarations, imported as `import type … from 'claude-code'`, and the declarations are kept in the `types/` folder inside `mods/`. A mod can be run from source with `--plugin-dir`, as here for the `diff` mod:

```
claude --plugin-dir mods/diff
```